**`items.capabilities.thinking.types.adaptive`**

`items.capabilities.thinking.types.adaptive` belongs to the `anthropic_models` data source of the Anthropic Terraform provider. It reports whether a listed model accepts thinking with type 'adaptive'. Under that type, the model itself decides whether to think and how much to think. The answer is carried in a read-only Boolean named `supported`, one per model entry in the `items` list.

```text
items.capabilities.thinking.types.adaptive.supported   (Boolean)
```